# Self-test: who is the server when it calls a cloud?

These questions cover access and identity for self-hosted Claude Managed Agents, whose server can send model calls to a cloud provider instead of the Claude API. Try each one before reading the answer.

**1. A colleague wants access to self-hosting. What are the routes?**
Requests go to your Anthropic account team. A member of a Claude Console organization that already has access signs in to the Console and switches to that organization.

**2. The provider is Amazon Bedrock. Where does the signing credential come from?**
From the AWS SDK's default credential chain on the host. It may find a task role or a pod identity, or, on a workstation, `AWS_PROFILE` or `AWS_ACCESS_KEY_ID`.

**3. The AWS credential is valid. What must be true of the account's models?**
The ones your agents use must be enabled in it.

**4. The provider is `vertex` and the server runs on Cloud Run. Is a credentials file required?**
No. Google Application Default Credentials can use the service account attached by Cloud Run, Compute Engine, or GKE. The file named by `GOOGLE_APPLICATION_CREDENTIALS` is the other option.

**5. What does that Google setup still need?**
The identity needs `roles/aiplatform.user` on the project, and the project needs `aiplatform.googleapis.com` and your Claude models enabled.

**6. Name the three kinds of Microsoft Entra ID identity that can call Microsoft Foundry.**
A service principal, a workload identity on Azure Kubernetes Service, and a managed identity. Whichever you use needs an Azure role on the Foundry resource that allows calls to its model deployments.

**7. Which of the three uses `AZURE_CLIENT_SECRET`?**
The service principal, together with `AZURE_TENANT_ID` and `AZURE_CLIENT_ID`.